**Q: I can't find `send_query()` among the `claude_agent_sdk` imports. Where does the Claude Cookbook's chief of staff example get it, and what arguments does it take?**

It comes from the example project itself. The chief of staff example, built on the Python Claude Agent SDK, wraps its agent loop in `chief_of_staff_agent/agent.py`, and you import the function from there. `send_query()` takes four parameters: `prompt`, `continue_conversation`, `permission_mode` and `output_style`.

```python
from chief_of_staff_agent.agent import send_query

result, messages = await send_query(
    "/budget-impact hiring 3 senior engineers. Save your insights by updating the 'hiring_decision.md' file in /output_reports or creating a new file there",
    # permission_mode="plan",  # Enable this to use planning mode
    output_style="executive",
)
```

Everything else is set up in the agent file: the system prompt, max turns, allowed tools and the working directory. Edit `agent.py` to change any of those four settings.